# Worked example: one task with 1Password for Claude

Dana has a Claude Pro plan and uses Claude Desktop on a Mac, with Claude in Chrome and 1Password connected through 1Password for Claude, which is in beta. She asks Claude to check the status of an order at an online store where she has two accounts.

**Claude takes the browser.** Agentic Mode, a feature of the 1Password browser extension that guards the vault while an AI agent controls the browser, locks the extension down automatically. Its interface is hidden, and Claude is limited to the logins and one-time codes Dana approves for this task.

**The store asks for a sign-in.** Claude sends a credential request to 1Password, which shows Dana the vault item in question. She reads the prompt and sees that it names her old account. Her choices are to approve, swap, or deny, so she swaps in the current login and confirms with biometrics.

**1Password fills the form.** It then checks that no credentials were exposed on the page. Had the submission failed, 1Password would have cleared the filled values before returning control.

**The task ends.** Claude reports the order status, and its access to the login ends there. A new task tomorrow at the same store would need a fresh approval, because Claude holds no standing access to the vault.

Dana caught the wrong account by reading the prompt, a check to make on every request. The integration lowers credential exposure, but browser-based AI still carries risk, so before trying a sensitive account she reviews the Claude Help Center article "Use Claude in Chrome safely."